**One error message for two kinds of failed sign-in**

"Invalid credentials" is the message a user gets in the authentication example of Anthropic's "Scaling agentic coding across your organization", whether no account has that email or the password doesn't match. In each case the code raises `AuthenticationError("Invalid credentials")`. A successful sign-in instead produces two tokens plus the user's id and email:

```python
return {
    'success': True,
    'access_token': access_token,
    'refresh_token': refresh_token,
    'user': {
        'id': user.id,
        'email': user.email
    }
}
```

Both outcomes come from `login`, a method of the guide's sample `AuthSystem` class.